File changes to a Workday Extend app can be requested from Claude Code and then carried out by Workday's own agent. Four kinds of request trigger this delegation: creating, scaffolding, editing and fixing an Extend app. The project has to be open in VS Code or Cursor. Claude receives the request and hands it over, and Workday Developer Agent works on the files. This division of labor is provided by the Workday Developer Agent plugin for Claude Code.